Borrowing an administrator's role got the parking-garage signage tool past its access errors, but the developer wants the tool to have its own identity. Under its own role, calls to Claude returned a 403.

On Claude Platform on AWS, the Anthropic-operated offering with IAM-based access control, an IAM principal (the identity making the request) needs three actions to call the API:

- `aws-external-anthropic:CreateInference` on the workspace
- `sts:GetWebIdentityToken`
- `sts:TagGetWebIdentityToken`

The error text shows where to look. When a 403 `permission_error` names either of the two STS actions, the fix is to grant both of them to the IAM principal that the message names, not just the one action mentioned. If the tool authenticates with an API key, the principal also needs `aws-external-anthropic:CallWithBearerToken`.